**Hi! Beginner question: I want my Claude Managed Agents agent to skip every `.com` site, and to use one site whose name is in Japanese script. Can the domain lists do both?**

Only the second. Entries in `allowed_domains` and `blocked_domains` for the `web_search` and `web_fetch` tools must be full domains such as `example.co.uk`. A bare top-level domain like `com` is refused, as are registry suffixes like `co.uk` and `gov.uk` and single-label names like `intranet`. You would need to name the individual domains, up to 64 per list, or allowlist the sites you do want.

For the Japanese name, convert it first. Non-ASCII characters aren't accepted, so an internationalized domain name goes in as its Punycode form, the ASCII spelling that uses `xn--`.